Unattended runs of Claude Managed Agents need a plan for approval requests. The application's event-streaming loop is what answers a tool call that has paused, and with no person watching, it should respond `deny`. A loop that responds `allow` to all paused calls is never the right design. This handling matters for agents whose tools can pause for approval, which happens under `permission_policy: { type: "auto" }`, the `auto` permission policy.